**`rbac_groups` mode and members outside the listed groups**

`rbac_groups` mode in Claude Code managed settings determines what happens to a member who belongs to none of the listed RBAC Groups. After the switch, that member receives the default settings. If no default is set, the member receives no settings. The organization settings are not used as a fallback in either case. The mode is set through the Claude Code Managed Settings API, which is in beta and available to Claude Enterprise organizations only.